A request whose spans never reach your observability platform may have arrived at the Claude API marked as unsampled. In that case the API skips the request's OpenTelemetry span and everything that would sit below it. A different symptom, API spans standing apart from your application's traces, is simply the default until you connect them. Both behaviors come back to one place: the W3C `traceparent` header, from which the API takes each request's trace context and sampled flag.